**Edit with Claude** is the menu option that starts a customize session for a plugin in Claude, the session in which Claude rewrites the plugin's generic skills to fit your team. To reach it, open your plugins, select the plugin you want, and choose Edit with Claude from that plugin's menu. Claude may tell you that customizing is only available in the desktop app. In that case, start the session in Claude Desktop.